Changing only the model ID from Claude Sonnet 4.6, Sonnet 4.5, Sonnet 4 or Haiku 4.5 to Claude Sonnet 5.6 breaks any Messages API request that reserves a token count for thinking. The API answers with status 400 and the text `"thinking.type.enabled" is not supported for this model. Use "thinking.type.adaptive" and "output_config.effort" to control thinking behavior.` The rejected setting is the thinking budget, written as `thinking: {"type": "enabled", "budget_tokens": N}`, and it has to come out of the request.